**Knowing when a telemetry destination listing is finished**

A client that pages through an organization's telemetry destinations with the Claude API needs a signal to stop, and that signal is a null cursor. Until then, each response from `GET /v1/organizations/telemetry_destinations` supplies a string cursor pointing at the next batch. List Telemetry Destinations puts the cursor in `next_page`, and it puts the batch itself, TelemetryDestination objects from newest to oldest, in the `data` array. The final response contains this value:

```json
{
  "next_page": null
}
```

The snippet omits `data`, which the real response also carries.